**`page` and `next_page` on List Federation Rules**

`page` is an optional string query parameter of the Claude API's beta List Federation Rules endpoint. It takes an opaque cursor, a value you copy unchanged from the `next_page` field of the previous response:

```
GET /v1/organizations/federation_rules?page=<next_page value>
```

Each response supplies a `next_page` of its own. That field is a string while more results remain, and it is null once there are no more results.